# Briefing: duplicated logic and names in anthropic-sdk-python

**Subject.** REVIEW.md, the review instructions of the anthropics/anthropic-sdk-python repository, names several forms of duplication that reviewers report as Important, alongside functional bugs.

**Copies of logic and lists.** When logic exists more than once, a fix to only one copy is a finding. A hand-written list of fields, variants or names that generated code also carries is a finding when a missed member would cause a bug and there is no tripwire test, meaning a test that catches the missed member. Any behavior change needs a test that fails before the change and passes after it.

**Platform clients.** The beta `Messages` and `AsyncMessages` classes live in `src/anthropic/resources/beta/messages/messages.py`. A new public method on either is reported when `src/anthropic/_cloud_clients/bedrock/_beta_messages.py` or `src/anthropic/_cloud_clients/vertex/_beta_messages.py` fails to assign it. An endpoint that the platform does not serve may be omitted.

**Second names for a type.** A `TypeAlias`, a plain assignment or an empty `BaseModel` subclass that does nothing but rename an existing type is reported. The exception is a rename that keeps an old public name importable.

**Error exports.** Shared errors are exported from `src/anthropic/tools/__init__.py`. An error exported from `src/anthropic/tools/browser.py` or `src/anthropic/tools/computer.py` is a finding when it is not specific to that toolset.

**Where the rules are edited.** The platform-client, renaming and export rules sit under "This repository's own rules", the part of REVIEW.md that covers review of hand-written code. A generator writes the rest, including the rules on copies, lists and tests, and changes to those belong in the generator.